The program director at a community radio station notices that the playlist agent believes the jazz hour airs on Wednesdays. It moved to Sundays. The developer's first idea is to open a session and talk the agent into fixing its own note.

No session is needed. The note lives in a memory store, the beta Claude Managed Agents feature for text that persists across sessions. Every memory in a store is addressed by a path, and developers can read and edit it directly through the API or the Claude Console. The same access serves for tuning content, importing it and exporting it.

The correction is also reversible. Any change to a memory creates an immutable memory version. Those versions form an audit trail and allow point-in-time recovery, so the station can look up the earlier Wednesday wording and recover it if needed.